**`ctx.mcpReq.envelope` and what a call declares**

`ctx.mcpReq.envelope` holds the values from which a TypeScript MCP server (`@modelcontextprotocol/server` 2.4.0) learns whether a call from Claude declares file uploads or downloads. The settings of the experimental extension `io.modelcontextprotocol/files` sit under `"io.modelcontextprotocol/clientCapabilities"`, in `extensions`. Anthropic's sample treats a call as declaring neither direction when its protocol version is older than `"2026-07-28"` or when the settings contain `revision`, a field that this server doesn't know.

```ts
const FILES = "io.modelcontextprotocol/files";
const envelope = (ctx.mcpReq.envelope ?? {}) as Record<string, any>;
const isNew = envelope["io.modelcontextprotocol/protocolVersion"] >= "2026-07-28";
const settings = envelope["io.modelcontextprotocol/clientCapabilities"]?.extensions?.[FILES] ?? {};
const declared = !isNew || "revision" in settings ? {} : settings;
```